**An importer that should not fail on an unfamiliar value**

Strict validation against a fixed list of values is the wrong approach for one field of Claude Enterprise local session transcripts. An importer reading Compliance API messages should accept types and reasons it has never seen, and should count the affected records as existing but unavailable or unverified rather than as gaps. Some of them explain themselves: endpoint-generated markers and client-asserted assistant history open with bracketed text such as `[system prompt content not shown]` in a `text` block with `truncated: true`. The field that calls for this tolerance is `provenance`.